**Can someone map the GUIDs in this decoded token? It came from my AKS pod's `client_credentials` call and I'm writing an Anthropic federation rule for it.**

```json
{
  "iss": "https://login.microsoftonline.com/<TENANT_ID>/v2.0",
  "sub": "9f8e7d6c-1a2b-3c4d-5e6f-...",
  "aud": "<APP_ID>",
  "oid": "9f8e7d6c-1a2b-3c4d-5e6f-...",
  "tid": "<TENANT_ID>",
  "azp": "<IDENTITY_CLIENT_ID>",
  "ver": "2.0",
  "exp": 1775527120
}
```

This is the Microsoft Entra v2.0 token that Workload Identity Federation for the Claude API evaluates on Azure Kubernetes Service (AKS). Its claims have the same shape as those of a managed identity token:

- `iss` is your tenant's v2.0 issuer URL.
- `sub` and `oid` both hold the managed identity's object ID.
- `aud` is the client ID of the app registration representing the Claude API audience.
- `tid` is your tenant ID.
- `azp` is the managed identity's client ID, the same value as `AZURE_CLIENT_ID`.
- `ver` is `2.0`.